# Decision guide: which control to use on a session in the Claude Agent SDK for TypeScript

The Claude Agent SDK for TypeScript offers methods and control requests that a host application uses to inspect or adjust a session. Match the need to the control, and confirm that the installed version is at least the one listed.

| Need | Control | Added in |
|---|---|---|
| See what fills the context window | `getContextUsage()` | 0.2.86 |
| Pick up plugin changes | `reloadPlugins()` | 0.2.85 |
| Activate an MCP channel from the SDK | `enableChannel()` | 0.2.84 |
| Set permissions per tool on a remote MCP server | `permission_policy` in `mcp_set_servers` | 0.2.111 |
| Keep `Edit` working after its `Read` left the context | `seed_read_state` | 0.2.83 |

Choose `getContextUsage()` when you want usage split by category. Its release also stopped requiring `session_id` on `SDKUserMessage`, since the SDK assigns one.

Reach for `reloadPlugins()` when plugins have changed. Besides reloading them, it hands back refreshed commands, agents and MCP (Model Context Protocol) server status.

For SDK-driven channel activation, `enableChannel()` came together with a `capabilities` field on `McpServerStatus`.

Per-tool `permission_policy` values were added for remote server entries, meaning http or sse, in the `mcp_set_servers` control request. They are applied to the session's allow/deny rules.

The `seed_read_state` control subtype addresses one narrow situation: the `Read` that preceded an edit was removed from context. It fills `readFileState` with `{path, mtime}` so that the `Edit` tool can proceed.